**Am I right that Serena can edit code as well as search it? I'd like to know what the actual tools are called.**

Yes, Serena, the semantic code analysis MCP server in the Claude plugin marketplace, has tools for both. On the retrieval side, its listing names `find_symbol` and `find_referencing_symbols` as tools for symbol-level code extraction, where a symbol is a named element such as a class, function or method. On the editing side, it offers precision editing operations, and `insert_after_symbol` is the one the listing names. These names are given as examples of each kind of tool. The listing's sample prompts include a matching edit request: "Insert a logging statement after the validateInput method".